An alert at a genealogy service is supposed to fire when its long-running agent spends too many tokens condensing its own session history. The alert has gone quiet since mid-December, even though sessions are as long as ever.

The agent runs in Claude Managed Agents, and the alert queries API tracing, which exports spans to an OpenTelemetry destination. On December 16, 2026, API tracing began covering compactions in Managed Agents sessions. With that change, a compaction's model and token usage moved onto the spans for its model requests.

The alert still reads those values from the compaction span, `anthropic.compaction`. Any query written that way needs updating. The developer points the alert at the spans for the compaction's model requests and reads the model and token usage from them.